Before connecting a customer's bucket to a recruiting chatbot built on Claude, a platform engineer drafts a checklist of settings to switch on by hand: ownership, public access, version history, encryption.

None of that needs manual work. The Terraform setup file for an Enterprise Frontier Safeguards (EFS) customer-held Amazon S3 bucket on Claude Platform configures all of it:

- Object ownership is `BucketOwnerEnforced`.
- `block_public_acls`, `block_public_policy`, `ignore_public_acls` and `restrict_public_buckets` are all `true`.
- Versioning status is `Enabled`.
- Default encryption is `aws:kms`, using the KMS key that the setup itself creates, with `bucket_key_enabled = true`.

Each of these resources carries `prevent_destroy`, as do the lifecycle configuration, the S3 Inventory configurations and the bucket policy. Terraform therefore refuses a plan that deletes or replaces them while their blocks remain in the file. Deleting a block removes that protection, and the next apply destroys what it described.